**Q: I set up a Workload Identity Federation rule on Claude Platform that checks just the audience, and it got refused. Isn't that enough?**

It isn't. A rule's `match` block decides whether Anthropic accepts an incoming JWT, and it offers four matchers: `subject_prefix`, `audience`, `claims` and `condition`. At least one of `subject_prefix`, `claims` or `condition` has to be set. Anthropic rejects a block holding only `audience`, and an empty block too, as a guard against rules that would let in every token an issuer produces.

Keep your `audience` check and add one of the other three. Matchers combine with AND logic: the JWT must satisfy every one you populate. With both `audience` and `subject_prefix` filled in, a token passing only one is not accepted.